`retired_keys` is the place in a Google Cloud project's data controls where an old Cloud KMS key is listed for Enterprise Frontier Safeguards (EFS, beta, on Google Cloud's Agent Platform). A key moves there only after EFS stops using it for new data, which is not necessarily the moment its setting changes. The Java and PHP SDKs call the field `retiredKeys`, while the C# and Go SDKs call it `RetiredKeys`. It is read through the data controls API, which is in beta on the Claude API.